A freelance developer named Tomás keeps abandoning tutorials that explain an idea and then never step through it. His next client project involves the Model Context Protocol (MCP), and the brief mentions sampling and progress reporting, two things he has never built.

The Claude Academy course "Model Context Protocol: Advanced Topics" suits his way of learning. Its "Core MCP features" part treats three topics, and every topic gets a lesson with a walkthrough directly after it:

- "Sampling", then "Sampling walkthrough"
- "Log and progress notifications", then "Notifications walkthrough"
- "Roots", then "Roots walkthrough"

That makes six items in total. For his project, Tomás takes the first two pairs, which address sampling and notifications. The pair on roots closes out the part, so finishing it completes "Core MCP features".